"Claude with Google Cloud's Vertex AI" is a course offered by Claude Academy. It is organized into eight topic modules followed by a Final assessment. In order, the topic modules are Accessing Claude with the API, Prompt evaluation, Prompt engineering techniques, Tool use with Claude, Retrieval Augmented Generation, Features of Claude, Model Context Protocol, and Agents and workflows.